**Q: Someone left our company and we think they're breaching their agreement. I'm fairly new to this. What would the litigation-legal plugin put in a letter to them?**

Absent a template of your own, the /demand-draft skill in Anthropic's claude-for-legal repository uses its employment separation demand skeleton. The letter describes the relationship (ex-employee, dates of employment), then the post-employment obligations breached, such as confidentiality, non-solicit, non-compete or IP assignment, citing the agreement. It states the specific conduct alleged and demands that the person cease, return property or IP, and confirm compliance, with non-disparagement reinforcement if applicable. Consequences follow: litigation, injunctive relief, and fee-shifting if the agreement provides it. An offer of informal resolution appears only if strategically appropriate. A preservation demand and signature block finish the draft.